**Q: I'd like to begin with a cheap Claude model and move up only if I have to. What does that process look like?**

That is the efficiency-first approach, and it begins with Claude Haiku 5.5, a faster and more cost-effective model. It has four steps:

1. Build your implementation on Claude Haiku 5.5.
2. Test your use case thoroughly.
3. Evaluate whether the performance meets your requirements.
4. Upgrade only if necessary, to close a specific capability gap.

The last step sets the condition for leaving Claude Haiku 5.5. If testing shows that it meets your requirements, you stay on it. If testing exposes a particular capability that is missing, that gap is the reason to upgrade.